**Annotated listing: one step inside a tool loop (Python SDK, Claude Opus 5.6)**

The request below sits in the middle of a Messages API tool loop. It hands Claude a tool result and prints any interleaved thinking, the reasoning Claude does between tool calls.

```python
client = anthropic.Anthropic()
tool_use_id = "toolu_01D7FLrfh4GYq7yT1ULFeyMV"

response = client.messages.create(
    model="claude-opus-5-6",
    max_tokens=16000,
    thinking={"type": "adaptive", "display": "summarized"},  # (1)
    tools=[{
        "name": "get_record",
        "description": "Get a product or supplier record by ID.",
        "input_schema": {
            "type": "object",
            "properties": {"id": {"type": "string"}},
            "required": ["id"],
        },
    }],
    messages=[
        {"role": "user",
         "content": "Will product MUG-7 sell out before a reorder lands?"},
        {"role": "assistant", "content": [  # (2)
            {"type": "tool_use", "id": tool_use_id,
             "name": "get_record", "input": {"id": "MUG-7"}}]},
        {"role": "user", "content": [  # (3)
            {"type": "tool_result", "tool_use_id": tool_use_id,
             "content": "stock: 140, sales by week: 20, 35, 61, "
             "suppliers: SUP-2, SUP-5"}]},
    ],
)

for block in response.content:  # (4)
    match block.type:
        case "thinking" if block.thinking:
            print(f"Thinking: {block.thinking}")
        case "tool_use":
            print(f"Tool call: {block.name}")
        case "text":
            print(block.text)
```

1. Setting `display` to `"summarized"` is how the thinking becomes readable. Check the thinking blocks in every response of the loop, not just the first.
2. This message stands for Claude's previous response. It must go back whole. Had that response contained thinking blocks, they would belong here beside the `tool_use` block.
3. The result travels in a user message, and its `tool_use_id` matches the `id` of the call it answers.
4. Because the request returns a result, the response can open with thinking about it. The guard `if block.thinking` prints only blocks that have text.

The data comes from a made-up case. In it, Claude reflects here that sales of 20, 35 and 61 are rising, which makes an average too low. After finding a 2-week supplier lead time, it concludes that 140 units will likely run out in the second week. A version that thinks only once says the stock should last.